**Speeding up follow-up questions about one annual report**

*Analysts fire question after question at the same PDF through our Claude integration. Is there a small change that helps?*

Turn on prompt caching, which improves performance when the same document is analyzed repeatedly. For a PDF, you do it by marking the `document` content block: add `"cache_control": {"type": "ephemeral"}` as a top-level field of the block, at the same level as `type` and `source`. With `pdf_data` holding the base64-encoded report, the block for a Messages API request in Python looks like this:

```python
{
    "type": "document",
    "source": {
        "type": "base64",
        "media_type": "application/pdf",
        "data": pdf_data,
    },
    "cache_control": {"type": "ephemeral"},
}
```

Put the analyst's question in a `text` block after it.